A travel agency's prompt-checking service is on a public URL, so its developer wants proof that calls come from Anthropic. His check passes locally, then fails behind a proxy that rewrites header names as `Webhook-Id`.

The service is an AI security server for Inference hooks, available only to Claude Enterprise organizations. Anthropic signs its requests according to the Standard Webhooks specification, with three headers: `webhook-id`, `webhook-timestamp` and `webhook-signature`. Anthropic sends the names in lowercase, but proxies are free to re-case them, so the lookup must be case-insensitive. In Python, with `headers` as a dictionary of request headers:

```python
lowercased = {name.lower(): value for name, value in headers.items()}
message_id = lowercased["webhook-id"]
timestamp = lowercased["webhook-timestamp"]
signatures = lowercased["webhook-signature"]
```

A `KeyError` after normalizing means that a signing header is missing, and verification should return `False`.